**Q: Oops. I just submitted a batch to Claude from my Rust program and then noticed the prompts were wrong. I thought batches were fire-and-forget, so am I stuck with it?**

You can cancel it. The Message Batches API handle in the Claude API Rust SDK has a `cancel` method that takes the batch's ID:

```rust
let batches = client.messages().batches();
batches.cancel(&batch.id).await?;
```

`batch.id` is the identifier on the batch that `batches.create(requests).await?` returned, so use the ID you stored at that point. When your code reads batch results, a canceled request is a separate case of the `MessageBatchResult` enum from `Succeeded` and `Errored`, and calling `.kind()` on the result identifies it.